**Preserved-thinking telemetry: a per-request checklist**

Preserved-thinking telemetry covers Claude API models that bind thinking blocks to their conversation, such as Claude Fable 5.1 and Claude Opus 5.5. The `drop_block_probe.py` replay script records these items, and production should too:

- conversation id and turn index
- number of thinking blocks replayed
- every `input_transformations` entry
- the `anthropic-thinking-prefix-mismatch` header if present (unpublished, so never depended on)
- HTTP status, plus the error text on a 400
- request id
- a client-side digest of the bound parts: `system`, `tools` and the `messages` before each replayed block